**Q: Any conformance tests for MCP skills support yet?**

Yes. Skills conformance scenarios for the Model Context Protocol (MCP) Skills extension were merged on September 11, 2026, through pull request 330 of the modelcontextprotocol/conformance repository:

```
https://github.com/modelcontextprotocol/conformance/pull/330
```

That repository is separate from modelcontextprotocol/ext-skills, where the extension's specification is published. The scenarios landed two days before SEP-2640, the Skills Extension proposal, was merged on September 13, 2026. They matter to implementers because the Skills Over MCP Working Group defines its implementation success criterion as SDK and host implementations that pass the applicable conformance scenarios.